The Claude Cookbook recipe "Building evals" (March 3, 2024) takes a quick look at the completions before it grades them. A Python loop walks through `outputs`, the list of Claude's replies, alongside `eval`, the list of test items. For each item it prints the input, the golden answer (the reference used for comparison) and the output together. The leg-counting version looks like this:

```python
for output, question in zip(outputs, eval, strict=False):
    print(
        f"Animal Statement: {question['animal_statement']}\nGolden Answer: {question['golden_answer']}\nOutput: {output}\n"
    )
```